Console Admin API keys and Compliance Access Keys, the Compliance API's two key types, have different creators. Organization admins make Console Admin API keys on the Admin keys page of the Claude Console (`platform.claude.com/keys/admin-keys`). Primary owners and organization owners make Compliance Access Keys in claude.ai. A Compliance Access Key receives its access at creation and covers a single organization unless it is created at admin.claude.com, so the choice of organizations comes first.